Yusuf is writing a little utility that, given a project path, lists the saved agent conversations for it. It works for most projects but finds nothing for one deeply nested folder with a very long path.

Claude Code names each session directory under `projects/` after the absolute working directory, replacing every non-alphanumeric character with `-`. For example, `/Users/me/proj` becomes `-Users-me-proj`. These directories hold the `.jsonl` conversation histories, Claude Agent SDK sessions included, and `projects/` lives in `~/.claude/`, or in `$CLAUDE_CONFIG_DIR` when that environment variable is set.

The long path triggers an exception to the rule. Once the converted name exceeds 200 characters, Claude Code truncates it and appends a hash, so an exact comparison fails. Yusuf's utility should convert the path, take the first 200 characters of the converted name, and match those against the entries it lists in `projects/`.